# Decision guide: loosening QA and update settings in the Legal Builder Hub

The Legal Builder Hub plugin in Anthropic's claude-for-legal repository runs `/skills-qa` on a candidate community skill before install. These are the choices a user faces when adjusting that check through `/legal-builder-hub:customize`.

**If the check feels too strict.** QA strictness has three levels: lenient, middle and strict. It sets how aggressively `/skills-qa` flags issues, and it also covers which failure-mode checks are on. For a move from strict to middle, the `customize` skill's sample explanation reads: "`/skills-qa` will report the same findings but not block install on the medium band unless you confirm."

**If the user wants the check off.** The purpose of `/skills-qa` is to run the Legal Skill Design Framework checks: nine design parameters, three legal failure modes and a trust-surface check. The skill states that turning them off defeats the point. It tells Claude to flag this as guardrail degradation and to recommend the middle band in place of disabling the check.

**If the question is whether QA runs by itself.** That belongs to a different section, skill install defaults, which sets whether `/skills-qa` runs automatically before install and whether the install scope is user or project.

**If updates are involved.** Update preferences include a choice between auto-update and a prompt, plus check cadence (daily, weekly or on demand) and notification channel (Slack or in-session). Switching auto-update off means the hub prompts before applying updates. Auto-update on combined with QA strictness off is one of the internal inconsistencies that the skill tells Claude to flag. Another is a practice profile that doesn't match any installed plugin.